**I exported the Bedrock gateway variables. How can I tell Claude Code picked them up?**

Launch `claude` from the same shell in which you set the variables, then run `/status`. When Claude Code is routed to Amazon Bedrock through an LLM gateway, which is your organization's proxy in front of the model provider, the **Status** tab shows rows like these:

```text
API provider: Amazon Bedrock
Bedrock base URL: https://llm-gateway.example.com/bedrock
AWS auth skipped
```

The URL is the one you put in `ANTHROPIC_BEDROCK_BASE_URL`. Look at that row first: a missing base URL row means the variable didn't reach the Claude Code session. The same check, starting `claude` from the configured shell and running `/status`, applies to the other cloud provider routes.